**Q: A colleague gave me a repo for their plugin catalog. Claude Code says `Failed to add marketplace: Marketplace file not found at ...`. Is my git access broken?**

Access isn't the problem here. The message `Marketplace file not found at <path>/.claude-plugin/marketplace.json` appears after Claude Code has already cloned or downloaded the marketplace (the catalog it installs plugins from). It then looked inside for `marketplace.json` and found none at the expected path. The default location is `.claude-plugin/marketplace.json` at the repository root.

Since someone else hosts this marketplace, ask your colleague for the exact source they publish and add that. If the marketplace were your own, the fix would be to put the file at that location and re-add the marketplace.